**Q: I'm new to this area. Why would modernization projects that teams once gave up on be doable now?**

Anthropic's Code Modernization Playbook credits recent advances in agentic coding tools. It says these advances let development teams take on modernization projects that were previously deemed too complex, too risky or too resource-intensive. The playbook describes the tools as embedding powerful coding models directly into development workflows. That gives them deep codebase awareness, along with the ability to securely edit files and run commands directly in the development environments a team already has. Claude Code is the example of such a tool that the playbook names.